**The Redis Development plugin is just a fixed bundle of tips, right? It can't check the actual Redis docs?**

That's not right. Redis Development, listed in the Claude plugin marketplace as `redis-development`, does include best-practice guidance on data structures, the query engine, vector search, caching, and performance optimization. Its marketplace description also names a second feature: live lookup of the official redis.io documentation. So the plugin pairs its own Redis development advice with the ability to consult the official documentation on redis.io directly, and it is not limited to a static set of recommendations.